**Q: My Python code on Amazon Bedrock sends Claude a satellite image with "rate the fire risk." What matters most for getting a better assessment?**

The prompt. Complex visual analysis succeeds when a detailed, structured prompt guides Claude through specific analysis steps instead of asking for a simple assessment. The code can stay short:

```python
with open('./images/prop7.png', 'rb') as f:
    image_bytes = f.read()

messages = []

add_user_message(messages, [
    {"image": {"format": "png", "source": {"bytes": image_bytes}}},
    {"text": prompt}
])

response = chat(messages)
```

`add_user_message` and `chat` are helpers from Claude Academy's "Claude with Amazon Bedrock" course that add the user message and send the conversation. Put your effort into `prompt`, and make each risk factor a step: dense, close-packed trees near the residence, difficult access routes for emergency vehicles, overhanging branches, and overall tree density and spacing.